**Reading `"288.678000"` in a Claude for Government cost report**

The figure `"288.678000"` means roughly $2.89, not $288, because estimated cost is expressed in US cents. It covers usage on self-managed tiers and is an estimate rather than an invoice. The value is the `amount` field, which appears with `currency`, `list_amount` (equal to `amount`), and `requests`. Those four fields form the `cost` object, which takes the place of `usage` in rows returned by `/gateway-api/v1/organizations/analytics/cost`, a path of the Analytics API (beta).